`SetInsertLink(linkAttrs, start, end)` turns a range of chat text into a hyperlink in the Zoom Windows Meeting SDK. In the chat example from the partner-built Zoom plugin in Anthropic's knowledge-work-plugins repository, the first argument is an `InsertLinkAttrs` struct whose `insertLinkUrl` field holds the URL as a wide string. The call is made on the `IChatMsgInfoBuilder`, and `SetInsertLink(linkAttrs, 10, 22)` covers positions 10-21, the words "this website".

```cpp
const wchar_t* content = L"Check out this website for more info";
builder->SetContent(content);

InsertLinkAttrs linkAttrs;
linkAttrs.insertLinkUrl = L"https://zoom.us";

// Apply link to "this website" (positions 10-21)
builder->SetInsertLink(linkAttrs, 10, 22);
```